Before launching a plant care advice app, a developer fills in a table of every Claude Platform feature the app depends on, with columns for release status and data retention options. One row is still empty: the controls that choose where the model runs and where data is stored.

Those controls are the data residency feature, which covers inference geo (where model inference runs, set with `inference_geo`) and workspace geo (where data is stored at rest). Its status is stable on the Claude API, on Claude Platform on AWS, and on Claude Models on Google Cloud (Anthropic managed).

For the retention column, data residency is eligible for zero data retention (ZDR). That eligibility has a condition: restrictions apply to Covered Models. The row should read "stable" and "ZDR eligible, with restrictions for Covered Models," and the developer should check whether the app's model is a Covered Model.